Priced offers from multiple airlines can be returned in a single call to the Amadeus Travel Builder APIs, whether the trip is one-way, return or a complex multi-city route. Developers who want that search inside their own application can use the Amadeus Travel Builder plugin for Claude, where Amadeus provides a component named `flight-search` for writing the calling code.